**Migration note: `max_tokens` checks when moving to Claude 4.5 models and newer**

Applications written for Claude models older than Claude 4.5 often shrink `max_tokens` before each Claude API call. They do this so that input tokens plus `max_tokens` never exceed the context window, which is all the text a model can reference while it generates, including its own response. On those older models the precaution prevents a failed call, because the API returns a validation error whenever the sum is larger than the window.

**What changes.** Claude 4.5 models and newer do not reject a request over that sum. The API accepts it and starts generating. A response that finishes with room to spare is unaffected. A response that reaches the window limit is cut off and reports:

```
stop_reason: "model_context_window_exceeded"
```

Code that only caught a validation error should now also inspect the stop reason.

**Rehearsing before the switch.** An older model can be opted in to the newer behavior. Send the beta header `model-context-window-exceeded-2025-08-26` with the request, and the model uses the `model_context_window_exceeded` stop reason in place of the validation error. This lets you exercise the new handling while the older model is still in service.

**What to keep.** An accepted request can still produce a truncated answer, so measuring the input remains useful. Use the token counting API to estimate token usage before sending messages to Claude, and compare the estimate with the model's window.

**What not to subtract.** Include any cached prompt prefix in that comparison. Prompt caching changes what you pay for the prefix tokens, but they occupy the context window all the same.